**Half our traffic goes through Microsoft Foundry and half through Amazon Bedrock. Can I compare Claude's effort levels on both, and what's the ZDR status?**

Both work. Comparing effort levels means sending one prompt at each effort setting, which governs how many tokens Claude spends, and looking at tokens and time. It is stable on these platforms:

- Claude API
- Amazon Bedrock
- Amazon Bedrock (bedrock-runtime)
- Claude Platform on AWS
- Claude Models on Google Cloud (Anthropic managed)
- Claude Models on Google Cloud (Google managed)
- Microsoft Foundry

As for zero data retention (ZDR), the feature is eligible, with the exception that restrictions apply to Covered Models. Whichever platform you use, the available effort levels differ by model, so remove any level that yours lacks.